An IT administrator at an insurance carrier keeps an inventory of the add-ons that staff connect to Claude. The underwriting group has asked for Verisk's add-on, and he needs to record exactly which tools come with it.

The Claude marketplace page for the Verisk Underwriting Intelligence plugin lists five tools:

```
iso_losscost_activity_get
iso_losscost_experienceindex_get
iso_losscost_indications_get
iso_visualizer_skill_include
iso_premium_audit_advisory_get
```

All five names begin with `iso_`. Three share the longer prefix `iso_losscost_`, and four end in `_get`, with `iso_visualizer_skill_include` as the one exception. The listing gives these names without individual descriptions, so his inventory can copy the identifiers as written. He can also note the plugin's stated purpose, which is to bring select Verisk underwriting content, insights, workflows and functionality into Claude for authorized customers.